**What puts work in a self-hosted environment's queue**

Creating a session adds an entry to a self-hosted environment's queue, and so does sending new messages to a session that has been dormant for a long time. Polling is how those entries get picked up: the environment worker asks for work to run in a self-hosted sandbox. The Claude API calls each queued entry a work item and, in beta, exposes it as a `BetaSelfHostedWork` resource.